**Is moving computer use to the 5.2 models just a matter of renaming the tool type?**

There's more to it. Claude Fable 5.2 and Claude Mythos 5.2 support computer use through the `computer_toolset_20260801` toolset. Declare it in `tools` with no `name` or display dimensions, drop the beta header, and then update your agent loop for the toolset.

Whether the change is forced depends on the platform. A `tools` entry of type `computer_20251124`, the earlier tool, returns a 400 error everywhere except Amazon Bedrock. On Amazon Bedrock both models still accept it: with the InvokeModel API, send `computer-use-2025-11-24` in the `anthropic_beta` array of the request body.